**Q: Claude built my career plan around three roles, and now I've stumbled on UX writing, which fits me better than I expected. Do I need to start from scratch?**

No. Claude can revise an existing career plan when your priorities shift or a new opportunity turns up. Share the new job posting and ask it to analyze the role and update the plan. Claude keeps the structure you already have and adapts the content to the changed circumstances.

For your case: "I just discovered UX writing roles that combine my interests. Can you analyze this job posting and update my action plan to include this career path?"